**Whose prices apply when a fallback model finishes a Claude request**

When Claude Fable 5.2 is declined partway through its output and another model completes the turn, both parts are charged. Normal rates cover the mid-stream decline, and the second model's work is priced at that model's own rates. This is the billing behavior of refusal fallbacks, the beta `fallbacks` parameter of the Claude API. A decline before any output is covered separately in [How refusals are billed](https://platform.claude.com/docs/en/build-with-claude/refusals-and-fallback#how-refusals-are-billed).